A developer writing a browser driver for a job board aggregator hands whatever address arrives straight to the automation library. In review, a colleague asks what happens with an address that doesn't begin with `http`.

It would be passed along. The browser toolset in the Anthropic Python and TypeScript SDKs (beta) never checks a URL's scheme, the prefix before the colon. Refusing unwanted schemes is the driver's job, and it must reject every one you don't mean to open. Examples include `javascript:`, `view-source:`, `data:`, and `file:`.

Most drivers need just `http` and `https`, and job boards fit that case. After parsing with Python's `urlsplit`, the test is `parts.scheme in ("http", "https")`. A URL policy passed as `url_policy` (`urlPolicy` in TypeScript) can apply this test and raise `ToolError` on failure, which stops `navigate` from running.